**Comparing ways to run a build and evaluate loop**

The README of anthropics/cwc-long-running-agents, an unmaintained demo repository of harness examples, describes two ways to keep an agent's build → evaluate → rebuild cycle going and lists a hosted runtime as a further pattern.

**Built-in `/goal`.** This Claude Code command is a completion checker set in one line:

```
/goal every feature in PROGRESS.md is implemented, committed, and its tests pass
```

A separate fast model checks the condition after every turn and keeps the session going until it is met. No contract file or hooks are required. The command works the same in interactive Claude Code, `claude -p` and Remote Control, with or without the repository's primitives.

**A custom evaluator as the gate.** This route uses the default-FAIL contract, in which features in `test-results.json` start as failing and the `verify-gate` hook demands evidence, plus the user's own `evaluator.md` prompt. The loop lives in the user's code, and its shape depends on the surface.

| Surface | Mechanism |
|---|---|
| Claude Code | A custom Stop hook runs the evaluator as a fresh `claude` process after each turn and blocks on anything but `PASS`. |
| Headless (`claude -p`) | A wrapper script calls `claude --agent evaluator -p` between builds. |
| Agent SDK | Generator and evaluator run as separate `query()` calls, as in the `evaluator_optimizer` cookbook notebook. |

On this route the builder writes `test-results.json`, after the evidence read that verify-gate enforces, while the evaluator gives a separate verdict. The wrapper should write the contract on `PASS` instead if "all true" is meant to signify "independently confirmed."

**Hosted runtime.** With Claude Managed Agents, Anthropic hosts the loop, the sandbox and the scheduling, so the user runs none of them.